A construction equipment rental firm backs up Claude's website rules as JSON and hopes to recreate them later by posting the saved records back. The saved objects contain more fields than the developer ever sent.

Those extras come from the Claude Tag API (beta, Claude Enterprise organizations only), which returns each domain entry with added fields. `read_only` is a boolean that is `true` for a read-only entry. `created_at` and `updated_at` are RFC 3339 timestamps for when the entry was added and when it last changed. `match.condition` holds an extra condition on the request, written in Common Expression Language (CEL), and is `null` when there is none.

A request that adds an entry takes `match` and `action`. The API can't set `match.condition`, so a restore script can't reproduce the condition of an entry that has one.